A developer at a language school needs lesson sound from Zoom at 16kHz for a transcription service, and a colleague suggests asking for two-channel sound as well. He is unsure whether to type 16000 and whether two channels are always allowed.

In the `@zoom/rtms` SDK, which receives Zoom RTMS media, both settings are small numeric codes passed to `client.setAudioParams` before `client.join(payload)`. The SDK Quickstart in the partner-built Zoom plugin (anthropics/knowledge-work-plugins repository) defines `sampleRate` as 0 for 8kHz, 1 for 16kHz, 2 for 32kHz and 3 for 48kHz, so he enters 1. `channel` is 1 for mono or 2 for stereo. Stereo carries a condition: it is available only with the OPUS codec, which is `codec: 4`. Following his colleague's suggestion therefore means these values:

```javascript
codec: 4,          // OPUS
sampleRate: 1,     // 16kHz
channel: 2,        // Stereo (only with OPUS)
```